A freelance consultant must send a client a short plan for a Zoom integration by Friday, and a long menu of options would not help either of them decide. The `choose-zoom-approach` skill in the partner-built Zoom plugin, part of Anthropic's knowledge-work-plugins repository, defines what Claude should deliver when choosing a Zoom architecture. It lists four things.

The first is one recommended path. The second is the minimum supporting components, in line with the skill's principle of adding only the pieces actually required. Third come the hard constraints and tradeoffs of that path. The last is the immediate next implementation step. For the consultant, those four items supply a single recommendation, a lean list of parts, the limits and compromises the client should know about, and the first piece of work to begin on.